**I'm new to tracing. I'd love to look at our Claude activity in connection with the people using our app. Does any partner tool focus on that?**

Mixpanel is the one to look at. It is an Anthropic partner platform, and it receives Claude OpenTelemetry traces tied to your application's users.

Since you're new, here are the terms. OpenTelemetry (OTel) is a vendor-neutral standard that most observability platforms support. A trace is the full record of a single request through your system, and a span is one step in it, like a model request or a tool use. The Claude API and the Anthropic SDK can create these traces for Messages API requests, tool uses, and Managed Agents sessions. You can send them to Mixpanel after setting up SDK tracing, API tracing, or both.